**Worked example: migrating an @claude mention workflow to Claude Code Action v1.0**

An interactive workflow is one in which Claude Code Action responds to @claude mentions on GitHub. The action's migration guide gives this v0.x step as its starting point:

```yaml
- uses: anthropics/claude-code-action@beta
  with:
    mode: "tag"
    anthropic_api_key: ${{ secrets.ANTHROPIC_API_KEY }}
    custom_instructions: "Follow our coding standards"
    max_turns: "10"
    allowed_tools: "Edit,Read,Write"
```

The first edit is to the `uses:` line, where `anthropics/claude-code-action@beta` becomes `anthropics/claude-code-action@v1`. The `anthropic_api_key` input stays exactly as it was.

Next, the `mode: "tag"` line is deleted. The `mode` input, whose v0.x values included "tag" and "agent", is deprecated because v1.0 picks the mode automatically from context.

The three remaining inputs then move into `claude_args`, the input that carries Claude Code CLI flags. It is written as a multi-line block with one flag on each line:

```yaml
- uses: anthropics/claude-code-action@v1
  with:
    anthropic_api_key: ${{ secrets.ANTHROPIC_API_KEY }}
    claude_args: |
      --max-turns 10
      --append-system-prompt "Follow our coding standards"
      --allowedTools Edit,Read,Write
```

One of these conversions involves two similar flags with different effects. The deprecated `custom_instructions` input maps to `--append-system-prompt`, which adds the text to the default prompt and so matches v0 behavior. The flag `--system-prompt` replaces the default prompt entirely. In this example, `--append-system-prompt` keeps the default prompt and adds "Follow our coding standards" to it, as `custom_instructions` did in v0.x.